**Matching the review target to the command**

A working diff or a pull request can be reviewed either way in Claude Code: locally in your session, or in the cloud through ultrareview, a research preview feature. Those two are the targets of the cloud command, `/code-review ultra`. When you want to point a review at a path or a branch as the target, the local command covers those as well, since `/code-review` handles a working diff, a pull request, a branch, or a path.